A junior freight broker has access to her firm's shipping data but has never written a database query. Each time she needs a figure, she waits for a developer to pull it, and the market has often moved by the time it arrives.

If her firm uses Kpler, the Kpler MCP connector for Claude removes that step. Its marketplace listing says users can "Ask questions in plain English instead of writing API calls or SQL." With the connector added, Claude has read-only access to Kpler's maritime and commodities intelligence, so she types her question about freight markets or port calls as an ordinary sentence in Claude. She does not need to know Kpler's API or SQL, the language used to query databases.